An internal-tools developer at a construction firm is building a dashboard that charts organization activity over time using Anthropic's Compliance API. She assumed that the retention rules of Anthropic's zero data retention arrangement would limit how long its data lasts, and she planned only a short history view.

Data reachable through the Compliance API has its own retention model. It sits outside both the legacy zero data retention (Legacy ZDR) arrangement and the HIPAA arrangement, so their rules are the wrong guide here.

For her dashboard, the relevant part is the Compliance API's Activity Feed, which retains data for 6 years. She can design the date picker with that period in mind. The 6-year figure should not be applied across the whole Compliance API: claude.ai chat, file, and project content and session transcripts each follow separate rules.